Kenji is chief of staff at a logistics firm, and two documents sit on his desk: a recap of Monday's leadership call and a written analysis of the company's strategy. He wonders whether each can be turned into a board in Zoom, and whether the same action serves both.

The Zoom Whiteboard MCP server offers a separate tool for each kind of material. `create_a_whiteboard_for_meeting_summary` generates a whiteboard from meeting-summary style input, so it suits the recap. `create_a_whiteboard_for_strategy_analysis` generates a whiteboard for strategy-analysis content, so it suits the second document.

According to the Whiteboard MCP guide in the Zoom plugin, a partner-built plugin in Anthropic's knowledge-work-plugins repository, both tools are available on the Whiteboard MCP surface, and their request schema should be validated before use. Kenji's developer should check the input format each tool accepts before calling it.